**How an upstream tells Claude Code a failure is worth retrying**

An upstream provider can label a failed response as retryable or not retryable, and Claude Code weighs that label as one input when it chooses whether to send the request again. For the label to reach Claude Code through a gateway, the gateway has to relay the upstream's value without altering it. The label is the `x-should-retry` response header, where `true` means retryable and `false` means not retryable.